Effort is a parameter with five levels on Claude Opus 4.8: `max`, `xhigh`, `high`, `medium`, and `low`. It sets the balance between Claude's intelligence and the tokens spent, so capability can be exchanged for faster speed and lower cost. The setting is likely to be more important on this model than on any earlier Opus, which makes active experimentation worthwhile during an upgrade.